`model_context_window_exceeded` is a `stop_reason` value in the Claude Messages API. It appears when the response filled the model's context window, and the application should treat the output as truncated. It is distinct from `max_tokens`, the stop reason tied to the limit set in the request. With Resumable Messages (beta) enabled on a request, that feature's handling applies to this stop reason instead.